**Order of the `content` array in computer use requests**

The `content` array of a user turn can hold both instruction text and a screenshot image. In requests that use the computer use tool on the Claude API, which gives Claude mouse and keyboard control of a desktop, put the instruction text first and the screenshot after it. For supported models such as Claude Opus 5.5, having the description of the target available before the image is processed improves click accuracy.